**Decision Guide: Annotation, Sharing and Helper APIs in Zoom's React Native Video SDK**

This guide follows the React Native Video SDK troubleshooting notes in the partner-built Zoom plugin for Claude (anthropics/knowledge-work-plugins repository). It covers three feature areas that the notes flag as risky to build on without precautions.

*Does the new feature depend on annotation helpers?* The notes report that the crawled reference marks deprecation signals on the annotation helper type and class pages. Treat these APIs as version-sensitive, and verify that they are currently supported before adopting them for a new feature.

*Does the feature involve sharing?* According to the notes, the crawled React Native share docs carry explicit "not supported" caveats for some share paths and features. The caveats apply to some paths, not to sharing as a whole. The recommended response is to gate share features behind runtime capability checks, meaning the app tests while running whether a feature is available, and to supply a fallback UI for the cases where it is not.

*Does the app call helper or event APIs?* The notes warn of API surface drift, because the React Native reference includes many helpers, enums and types that evolve over releases. Two actions follow. Pin versions, and keep app-level adapter boundaries around helper and event APIs, so that the app reaches those APIs through a layer of its own code.

The three safeguards act at different moments. The annotation check happens before a feature is adopted, the share check happens at runtime, and version pinning with adapter boundaries shapes how the project is structured.